**Q: I was about to write a wrapper that resends refused Claude Fable 5.2 requests to a different model. Is there something built in?**

There is, depending on your platform. Setting `fallbacks: "default"` re-runs requests that Claude Fable 5.2 declines on another model. The parameter is in beta on the Claude API and on Claude Models on Google Cloud (Anthropic managed), and the request must carry the `server-side-fallback-2026-07-01` beta header. Check the list of permitted fallback models to see which targets are allowed.

Your wrapper is the other supported route: building your own retry is a valid alternative to the parameter. A declined request is identified by `stop_reason: "refusal"`, with the reason in `stop_details.category`.